The SEC compliance checklist in Anthropic's Claude for Financial Advisors plugin, a snapshot as of July 2026, flags three patterns concerning fees, certainty and pressure. Fee statements are flagged when they omit material fee components, as in "we only charge X" when other costs exist. Tax or legal conclusions are flagged when stated as certainties, as in "this is tax-free" without qualifiers or scope. Urgency or pressure tactics, such as "act now before it's too late," are flagged too.